**`permission_policy` (TypeScript Claude Agent SDK)**

`permission_policy` is a per-tool field for custom tools, available only in the TypeScript Claude Agent SDK and requiring v0.3.301 or later. The value `always_ask` makes `allowedTools` stop approving the tool's calls, so they can reach your `canUseTool` approval callback. The value `always_deny` blocks Claude's calls to the tool. In `auto` or `plan` permission mode, the auto mode classifier can still approve some `always_ask` calls unless the tool's annotations explicitly set `destructiveHint: true`.

```typescript
tools: [{ name: "get_temperature", permission_policy: "always_ask" as const }]
```